**Q: Will we have to leave the Cyber Verification Program to get EFS? And how would I find out about conflicts with anything else we're enrolled in?**

You can stay in it. Enterprise Frontier Safeguards (EFS, in beta) can be combined with the Cyber Verification Program.

That compatibility doesn't extend to every program, since EFS can't be combined with some Anthropic access programs. Tell your Anthropic account team or Anthropic support which programs your organizations use. Do this while checking limits, before you apply, because the Verification Portal (Anthropic's site for applying to programs) can accept an application from an organization that can't use what it applies for.